One swapped letter in a hostname cost a brewery's beer-pairing chatbot its first afternoon of traces. The Claude Console showed "Invalid address" for the export. Weeks later it showed "Temporary DNS failure", and the developer went hunting for another typo.

These OpenTelemetry delivery errors on the Claude API have different likely causes. The endpoint of a destination, where the API sends its spans, needs a hostname that exists and resolves to a public IP address. "Invalid address" suggests that it doesn't exist or doesn't resolve to one, so the fix is to correct the URL or the name's record. "Temporary DNS failure" suggests that the lookup itself failed, for example because the hostname's DNS server returned an error, so that server is the thing to check. The API retries both later, a limited number of times.